**Audit and review skills in Display & Video 360 Skills - Automations.app**

Display & Video 360 Skills - Automations.app is a plugin in the Claude marketplace. Its listing describes it as 12 AI agent skills for Google Display & Video 360, abbreviated DV360, and gives their range as programmatic campaign planning, PMP deals, pacing, creative, Floodlight, reporting and experiments. Each skill has an identifier and a defined job. Three of them examine how things are set up in DV360, each looking at a different object.

The first, `dv360-account-access`, concerns people and permissions. It audits DV360 account access along with user roles, advertiser IDs, report permissions and approval boundaries.

A second audit, `dv360-brand-suitability`, turns to brand suitability. It also covers inventory restrictions, exclusions and measurement coverage. The listing attaches a condition to this skill: it performs the audit without changing targeting.

The third, `dv360-creative-qa`, is described as a review, and its subject is the creative. It goes through formatting, preview, landing destinations, creative approval and inventory compatibility.

Two words recur across these descriptions with different meanings. Approval appears as approval boundaries in the account audit and as creative approval in the creative review. Inventory appears as inventory restrictions in the brand suitability audit and as inventory compatibility in the creative review.